A `PodMonitor` from the Prometheus Operator can scrape both processes of a Claude Code self-hosted environment, the runner and the orchestrator. It selects pods by the label `app.kubernetes.io/part-of: claude-code-self-hosted-runner` and reads `/metrics` from the named `health` port every 30 seconds. On-demand runner Jobs and orchestrator pods match only when they carry the same label and have a named `health` containerPort. Adjust the namespaces to your deployment. Self-hosted environments are in public beta on Team and Enterprise plans.

```yaml
apiVersion: monitoring.coreos.com/v1
kind: PodMonitor
metadata:
  name: claude-code-self-hosted-runner
  namespace: monitoring
spec:
  namespaceSelector:
    matchNames:
      - claude-runners
  selector:
    matchExpressions:
      - key: app.kubernetes.io/part-of
        operator: In
        values: [claude-code-self-hosted-runner]
  podMetricsEndpoints:
    - port: health
      path: /metrics
      interval: 30s
```